Provider support decides which refusal fallback mechanism a Java developer uses with Claude Fable 5.2. Where the server-side feature is available, the request carries the `fallbacks` parameter on the beta messages call with the header `server-side-fallback-2026-07-01`. Where the provider does not offer it, fallback handling moves into the client. Some form of opt-in is needed in both cases, because a refused request otherwise stops. The Claude Java SDK class for the client-side case is `BetaRefusalFallbackInterceptor`.